**Reading output, exit code and file IDs from executed code**

To see what code run by the code execution tool produced in the beta Claude Messages API, read four fields. Standard output is the string `stdout`, standard error is the string `stderr`, and the exit code is the number `return_code`. File identifiers are found by looping over the `content` array, where every `code_execution_output` entry supplies a `file_id`. The block that groups these fields is `code_execution_result`, one of the shapes inside a `code_execution_tool_result`.